Late on a Friday, an IT administrator at a retail chain learns that a plugin distributed through the company's Claude Enterprise marketplace contains an access key. The colleague who can prepare a clean build is away until Monday, so deleting and re-adding the plugin has to wait.

He changes the key first, since members may have copied it already. As a stopgap, he then sets the plugin's installation preference to "Not available" in Organization settings > Plugins & skills, on the "Inventory" tab. The setting has to cover everyone. A group-level override replaces the organization-wide preference for that group's members, so each group with its own setting must be switched to "Not available" too.

This hides the plugin from members and deletes nothing. All versions still hold the key until the plugin is deleted and added again.